**Agent Skills**

Agent Skills are a lightweight, open format for extending what an AI agent can do. A skill supplies the agent with specialized knowledge and with workflows for particular tasks. The format is standardized, so new capabilities and expertise reach an agent in one agreed shape: a folder built around a `SKILL.md` file of metadata and instructions.